**Q: I've been running regexes over exception text to work out why my Claude agent run failed in Python. It feels fragile. Is there structured data I can use instead?**

Yes. In Python Agent SDK 0.2.140 or later, a run that ends with an error result message raises `ResultError`, whose attributes carry that message's fields, so you can branch without parsing text:

- `subtype` (`str | None`), such as `"error_max_turns"` or `"error_during_execution"`
- `errors` (`list[str]`), an empty list when none were reported
- `result` (`str | None`)
- `api_error_status` (`int | None`)
- `terminal_reason` (`str | None`), such as `"max_turns"` or `"api_error"`
- `session_id` (`str | None`)
- `data` (`dict[str, Any]`), the raw result message payload

When classifying a failure, check `data["stop_reason"]` first, then `terminal_reason`, then `subtype`.